**Same Claude model, same prompt, same effort setting. Surely a rerun of my eval gives about the same score?**

Not reliably, and least of all on a small, hard eval set. In a measured migration on a frontier-hard eval, one configuration drew 11 of 20 on the selection pass, one point over the quality floor. The three fresh confirm runs of that identical configuration drew 11, 6 and 11. So a one-point margin at one repeat can turn out to be a 6, and it is not dependable evidence of a pass. When searching for a cheaper Claude API configuration, measure the noise bar (the spread across repeat runs) before you begin, and give any near-floor pass a second run before treating it as the configuration to beat.